When an MCP (Model Context Protocol) server runs as several instances behind a load balancer, follow-up requests for an asynchronous task typically have to reach the instance that holds that task's state in order to be handled correctly. SEP-2663 (Tasks Extension, created 2026-04-27, now a Final historical record) gives load balancers and other transport intermediaries what they need for this routing. Over Streamable HTTP, every `tasks/get`, `tasks/update` or `tasks/cancel` request MUST carry its `params.taskId` value in an HTTP header, and that header is `Mcp-Name`, defined by SEP-2243.